Some Claude Managed Agents sessions are already working from the moment they exist, so there is no earlier `idle` state for them to leave. A client whose logic says "work has begun once the session moves from `idle` to `running`" never sees that move for these sessions and blocks indefinitely. The fix is to read `status` from the create response. The sessions in question are those created with a non-empty `initial_events` array, which launches the agent loop within the create call itself.